A subtitle-checking service has a good eval, a set of checks that scores its Claude API outputs, but its logs kept no token counts and no usage or cost reports are at hand. Nobody can say what checking one episode costs.

Free history is the first choice for a cost-per-task baseline. With that unavailable, the `/claude-api cost-optimize` workflow moves to the second option: a paid baseline run of the project's eval. The token counts from the run are rolled up per task, with regular input, cache writes, cache reads and output each at its own rate.

Because the run spends real API money, it has a gate. The expected cost is stated first, worked out from token estimates and live pricing; "estimated - pending Step 1" (the step that produces those token estimates) is an acceptable first answer. The run starts only after the developer approves it.